# Reading a schema to predict how it will stream

A schema for Claude's JSON outputs (`output_config.format`, a structured outputs feature of the Claude API) says something about timing as well as shape. Consider a bug-report triage tool whose schema has four fields:

| Field | Definition | What the stream may do |
| --- | --- | --- |
| `severity` | String with `enum` | Can appear whole |
| `ticket_id` | String with `pattern` | Can appear whole |
| `affected_versions` | List of strings | Can appear whole |
| `analysis` | Long plain string | Usually word by word after 200 bytes |

The baseline rule is that the API emits the object one key and value at a time. Piece sizes might change, so no display logic should depend on them.

Only `analysis` is a candidate for a typing effect. After the first 200 bytes of a long string, the rest usually follows word by word. Adding `format`, `const`, `enum` or `pattern` to a string puts it in the group that can land in one piece, alongside lists of strings and lists of numbers. The platform matters too: on Amazon Bedrock and on Claude Models on Google Cloud (Google managed), any long string can be delivered at once, `analysis` included.

The tool's network layer must also survive quiet stretches. When a structured outputs stream pauses for long, the API sends `ping` events, and as much as 30 seconds can separate them. An idle timeout of 30 seconds or less risks closing a healthy connection, so the triage tool sets its limit above that figure.